**Use as is and Review instructions after a merge**

**Use as is** and **Review instructions** are buttons in a notice on a project's page in Claude Desktop on third-party (3P). The notice appears after you merge an imported duplicate into an existing project and the imported instructions are shown for review. **Use as is** accepts them, and **Review instructions** lets you edit and save them. Claude goes on following the project's own instructions and adds the imported ones only once you accept. Until you do, a project with a project chat opens without it. Before version 20.10192.0, a merge deletes the imported instructions if the existing project has its own.